Daniel, a QA analyst, reads that Claude can install an app on a "device" and digs a USB cable and an old iPad out of his drawer. Then he wonders where the list of available devices is kept.

The cable isn't needed. In the iOS Simulator pane of Claude Code Desktop, a public beta on macOS that shows an app running in Apple's iOS Simulator, a device means a simulated iPhone or iPad and not physical hardware. Xcode supplies these simulated devices, and the place to manage them depends on the Xcode version. On Xcode 27, Daniel uses Device Hub. On Xcode 26 and earlier, he goes to **Window > Devices and Simulators**. Those simulated iPhones and iPads are what Claude installs the app on and what the pane streams.